An IT administrator, Marcus, is preparing lab machines for a workshop where participants will build a weather tool for Claude for Desktop in Python. The machine images were made a while ago, and he needs to know which versions to confirm before anyone sits down.

The workshop follows the Python version of the Model Context Protocol (MCP) "Build an MCP server" tutorial, docs version 2026-07-28, which sets two system requirements. Python 3.11 or higher must be installed, and the Python MCP SDK must be version 2.4.0 or higher. Marcus upgrades any machine whose Python is older than 3.11 and makes sure no project pins the SDK below 2.4.0. The tutorial also assumes that participants are familiar with Python and with LLMs like Claude, which he mentions in the invitation.